Late in a heavy day of refactoring, Mateus notices that the grayed-out predictions in his Claude Code input have vanished. He changed nothing, and he relies on those hints to keep moving.

Claude Code pauses prompt suggestions, the name for those predictions, while an account is close to or at its usage limit. Mateus is near his limit, which explains the gap. Setting `CLAUDE_CODE_ENABLE_PROMPT_SUGGESTION` to `true` keeps the pause from applying until the limit is actually reached. To have that in every session, he adds it under the `env` key of `~/.claude/settings.json`:

```json
{
  "env": {
    "CLAUDE_CODE_ENABLE_PROMPT_SUGGESTION": "true"
  }
}
```

The value covers only the stretch in which he is approaching the limit. Once his account reaches it, the pause applies anyway.